An estate-sale appraisal tool chats with sellers about antique weapons and old medicine bottles, then fills a fixed-format catalog record. Bare test prompts get rescued by a backup model after a refusal, while the same prompts inside the real product stay refused.

Two parts of the production request can block server-side fallback, the beta (header `server-side-fallback-2026-07-01`) available on the Claude API and on Claude Models on Google Cloud (Anthropic managed).

The seller chat runs on a message thread, where the API might skip a fallback model. To reach a skipped model, the tool sends the full conversation with no thread. The catalog step attaches a schema, and some requests that use structured outputs or strict tool use get no fallback. Reading `stop_details` and `usage.iterations` on a refused response helps the developer tell the causes apart.